The author of a tabletop-campaign notes app uses the fish shell and has begun hand-writing Tab suggestions for the Claude API commands that he runs most. The homemade file covers only a few of them.

He can discard it, because `ant`, the Claude API's command-line tool, ships its own completion scripts for bash, zsh, fish and PowerShell. The command `ant @completion` generates one, and it takes the shell's name as an argument: `bash`, `zsh`, `fish`, or `pwsh` for PowerShell. For fish, the generated script is redirected into the completions folder:

```bash
ant @completion fish > ~/.config/fish/completions/ant.fish
```

A collaborator on another shell uses the same subcommand with a different name and that shell's own install step. The PowerShell argument is `pwsh`, and its commands put `'@completion'` in single quotes.